Data written before an AWS KMS key was added to Claude Enterprise isn't covered by it, because the key protects only what is written from then on. The addition of a customer-managed encryption key (CMEK) ends with a check of up to 30 seconds. A failed check reports **The encryption key couldn't be added.** A successful one, after which you click **Done**, reports **Encryption key configured.**